A music-library tagging agent works through thousands of albums with tool calls. Its loop slips in a note such as "use the label's genre names" and removes it before the next request to keep the transcript tidy. Claude API cache reads suffer on every turn.

Deleting the note alters history that was already cached, and prompt caching is a prefix match, so everything after that spot is invalidated. The cache-preserving replacement is a text block appended after the `tool_result` blocks in the user message and never deleted:

```json
{"type": "text", "text": "Reminder: use the label's genre names."}
```

Earlier copies stay in the transcript, and this form needs no beta. Models that support mid-conversation system messages also offer a turn-scoped system message with `clear_at: "next_user_message"`, likewise left in place, behind `mid-conversation-system-clear-at-2026-08-21`.